**What does the installation reference in the bio-research plugin's Nextflow skill actually cover?**

The nextflow-development skill, part of Anthropic's bio-research plugin in the GitHub repository anthropics/knowledge-work-plugins, includes an installation reference with six parts. It begins with a quick install of Nextflow. Docker setup comes next, then Singularity setup for HPC (high-performance computing) systems. After that it describes the nf-core tools, which it marks as optional, and shows how to verify the installation. The final part lists common issues and their fixes: a wrong Java version, Docker permission errors, and Nextflow not being found. The file is `bio-research/skills/nextflow-development/references/installation.md`.